**Q: I figured sampling support was purely a property of the Claude model. Why would the same model and the same body behave differently in two of our services?**

Compare the API versions that the services send, because the version matters first. On `2026-10-21`, no model accepts `temperature`, `top_p` or `top_k`. On `2023-06-01`, limited values are accepted, and the limits depend on the model and on whether thinking is on.

Claude Sonnet 4.6 shows the spread. With thinking off, `temperature` 0.5 is valid on `2023-06-01`. With thinking on, that version allows only 1. On `2026-10-21`, the parameter isn't accepted at all. Any value outside what the version and model accept returns a 400 error, so omit all three parameters from requests on `2026-10-21`.